**Auto permission mode**

Auto (settings key `auto`) is a permission mode in Claude Desktop's Code tab under which Claude Code works without routine permission prompts. A background classifier takes over the checking: before actions like most shell commands and network requests execute, it confirms that they match what you asked for. Auto requires Claude Opus 4.6 or later, Sonnet 4.6 or later, Haiku 5.5, or a Fable model, and organization administrators can turn it off.